Thirty-nine files, arranged in five groups, make up the reference material for the Zoom REST API in the partner-built Zoom plugin (anthropics/knowledge-work-plugins). The groups are named Core APIs, Communication, Infrastructure, Advanced and Additional API Domains. By the skill's own description, the 39 files cover all Zoom API domains. They are kept in the `references/` directory of the `build-zoom-rest-api-app` skill.